**Q: The Followrabbit plugin for Claude only reports on GCP costs, right? I'd still apply any savings by hand?**

No, reporting is only half of what it is described as doing. According to its listing in the Claude plugin marketplace, Followrabbit both reviews changes for their cost impact on GCP (Google Cloud Platform) infrastructure and auto-applies savings recommendations. The review step looks at how a change affects cost, and the auto-apply step puts recommended savings into effect. Followrabbit does this work using the followrabbit CLI, a command-line tool. The listing's own wording is: "Review changes for cost impact and auto-apply savings recommendations using the followrabbit CLI."